A dedicated `#claude-code` channel is the first adoption pattern listed in the Claude Code champion kit. The champion, meaning the engineer who promotes Claude Code within the team, creates the channel or opens a recurring thread in a channel that already exists. Two items get pinned: the link to the Claude Code Quickstart and one strong example. Questions are answered publicly so that everyone watching benefits from each reply. Setup takes approximately five minutes, and the effort afterwards is ambient.